Inside the function that runs its own tools, a crossword-construction agent keeps a counter of requests for expert help. The counter stays at zero, so the `claude-haiku-5-5` agent gets reminded to ask even after it has.

The help comes from the advisor tool (beta, Messages API, header `advisor-tool-2026-03-01`), which lets an executor model consult a stronger advisor model. Anthropic runs the advisor server-side, and the call appears in the response as a `server_tool_use` block named `advisor`, not as a client `tool_use` block. Inspect `response.content` after every request, in Python:

```python
advisor_called = False  # before the loop

# after each response
advisor_called = advisor_called or any(
    block.type == "server_tool_use" and block.name == "advisor"
    for block in response.content
)
```

The `advisor_called or` prefix keeps the flag true once it has been set, so a call on an earlier turn is remembered. Send the reminder, known as the nudge, only while the flag is false.